**Ending, re-listing and adding sessions in the MCP Inspector web client**

To shut down a backend-held connection together with its stdio server process, open Active Sessions in the MCP Inspector web client and use Terminate on it. The row disappears, and if some tab was still using that session, it receives word of the termination. To see the backend's current list again, press the refresh button. When a second Inspector tab with a separate session is needed, the control to use is New tab.